Remove a Telemetry Destination Workspace belongs to the Organization endpoints of the Claude API. Its job is to take one workspace off the workspace list of a telemetry destination, meaning an OpenTelemetry destination registered for the organization. The method is DELETE, and the path identifies the destination with `destination_id` and the workspace to remove with `workspace_id`:

```
DELETE /v1/organizations/telemetry_destinations/{destination_id}/workspaces/{workspace_id}
```